**Org domain rules versus agent domain rules: which wins?**

Neither overrides the other in Claude Managed Agents (beta header `managed-agents-2026-04-01`), because a site has to satisfy both. Organization-level domain settings live on the Capabilities page of the Claude Console. The agent's per-tool lists are the `allowed_domains` or `blocked_domains` values in its toolset.

For `web_search`, the agent receives only the results that the organization's restrictions and the agent's lists both allow. For `web_fetch`, a URL that any of the lists excludes produces an error result for the agent.

Suppose the agent's fetch entry allows `arxiv.org` while the organization blocks it for web fetch. A `web_fetch` call to that host returns an error result.